A new contributor has just changed how a tool event shows up in a sample analyst app and asks which checks to run before committing. The assistant-ui × Claude Managed Agents quickstart has four scripts:

```
npm run dev
npm run typecheck
npm run lint
npm test
```

`npm run dev` serves the app on http://localhost:3000 and binds localhost only. `npm run typecheck` runs `tsc --noEmit`. `npm run lint` runs eslint, which ignores the copy-in `components/` on purpose.

For her change, `npm test` matters most. It runs the golden-turn test for the reducer, the code in `lib/managed-agents/reducer.ts` that folds session events into messages, and it should be run whenever the event mapping changes.